When Claude declines to act on what a tool returned, or turns to the user for confirmation of instructions found there, check what the application put in that output. On the Claude API, the likely cause is that directions written by the developer are traveling inside the `tool_result` content. Claude is trained to be wary of instructions in that position, since it handles them as third-party text that may not be trustworthy.